A release engineer named Tomasz is reviewing a pull request in which a coding agent rewrote an automation job that calls Claude. Before approving it, he wants a short list of safeguards that must survive the rewrite.

In the GitHub repository anthropics/claude-agent-sdk-typescript, GitHub Actions workflow jobs that call Claude run with three protections. The first is an egress-firewall runner, `ubuntu-24.04-firewall`, which filters the job's outbound network traffic. The second is a network allow list, `.github/egress-firewall.yaml`, naming the hosts those jobs may reach. The third is auto permission mode, set by passing `--permission-mode auto` in `claude_args` on every step that runs the Claude Code action. The repository's `CLAUDE.md` tells coding agents to keep all three when they add or edit a workflow, so Tomasz checks the diff for each one.